A request that adds a service account to a workspace through the Claude API may carry a version string, such as `2026-10-21`, and an array of `AnthropicBeta` values in its headers. Neither one is required by the beta endpoint `POST /v1/organizations/workspaces/{workspace_id}/service_accounts`. The string is sent in the optional `anthropic-version` header, and the array is sent in the optional `anthropic-beta` header.